To learn how a tool call was handled in Claude Managed Agents (beta), whichever permission policy applies, inspect its `agent.tool_use`, `agent.mcp_tool_use`, or `agent.custom_tool_use` event. The result, one of `"allow"`, `"ask"`, or `"deny"`, is stored in `evaluated_permission`. The policy responsible is given by `type` inside the `evaluation` object. An `always_ask` policy yields `"ask"`, while `always_allow` yields `"allow"`, which these two fields show:

```json
{
  "evaluated_permission": "allow",
  "evaluation": {"type": "always_allow"}
}
```